**How to restrict an Anthropic CMEK key in AWS KMS to chosen workspaces**

These steps apply to an existing AWS KMS key that serves as a customer-managed encryption key (CMEK) for Claude Platform. The policy identifies workspaces by compartment ID, so collect those IDs first.

1. Open the Data retention page in the Claude Console (https://platform.claude.com/data-controls/retention). Pick the workspace in the dropdown menu at the top, then copy the **Compartment ID** shown under **Encryption key**. Repeat for each workspace that uses the key.
2. In your key policy JSON, swap the current `AllowAnthropicCMEKCrypto` statement for the one below. Insert your Anthropic organization ID and all the compartment IDs you gathered.

```json
{
  "Sid": "AllowAnthropicCMEKCrypto",
  "Effect": "Allow",
  "Principal": {
    "AWS": "arn:aws:iam::915198916910:role/anthropic-cmek-client-us"
  },
  "Action": ["kms:Encrypt", "kms:Decrypt"],
  "Resource": "*",
  "Condition": {
    "StringEquals": {
      "kms:EncryptionContext:anthropic:org_uuid": ["<ORGANIZATION_UUID>"]
    },
    "StringEqualsIfExists": {
      "kms:EncryptionContext:anthropic:compartment_uuid": ["<COMPARTMENT_UUID>"]
    }
  }
}
```

3. Check whether the key already protects data. If it does, this statement is not enough, and the policy needs one additional statement.
4. Go to the AWS KMS console (https://console.aws.amazon.com/kms), open the key, and click the **Key policy** tab.
5. Click **Switch to policy view** if that option is shown.
6. Click **Edit**, replace the JSON with your key policy, and click **Save changes**.